**Q: New to the Agent SDK. What does a basic call look like conceptually, and does it differ between Python and TypeScript?**

The pattern is shared. The Agent SDK, the library that embeds Claude Code in your own application, exposes a `query` function in both TypeScript and Python, along with the same primitives as the Claude Code CLI.

You hand it a prompt and a set of options, such as:

- `allowedTools`, which controls what Claude can do
- a system prompt
- a permission mode

Claude then streams messages back. Your code iterates over them and handles each one in whatever way the app requires.